**Q: New client, no IPS yet, no model assigned. Will Claude choose a sensible model for me to measure drift against?**

Claude won't choose. With no allocation target on file, the `portfolio-rebalance-review` skill in Claude for Financial Advisors tells Claude to show candidate model families and risk profiles from BlackRock Advisor Center, if it is connected, and let the advisor pick. It must never select a model or a risk profile for you. The drift table and every figure derived from it are then labeled "vs. advisor-selected illustrative model [name] — not a client IPS", where IPS means investment policy statement, and that label carries into the memo and the Executive Summary. If you decline, or Advisor Center isn't connected, Claude asks for target bands instead.